**Review the links after Claude edits a task's instructions**

Whenever Claude writes or changes a scheduled task's instructions for you, look over the links they contain. Those addresses get fetched with no question to you, because Manual mode in Cowork treats links in a scheduled task's prompt as ones that Claude fetches without asking. The behavior is that of the latest Claude Desktop, for tasks on your computer. It can differ in older versions or the cloud, and doesn't apply with an organization's own model provider.